`individual_auth_distinct_user_count` and `managed_auth_distinct_user_count`, returned by Get Connector Usage in the Claude Enterprise Analytics API, left out users who used a connector in chats that the session counting change had reached. A fix went live on November 23, 2026. For most organizations, the two counts now include most of those users, so they can be higher or hold a number where `null` appeared. Data for November 19, 2026 (UTC) and later was covered, which means counts pulled earlier can change. Days before that were not recounted.